# Review comments on a draft help-desk note about Claude for M365 telemetry

A colleague drafted five statements about the Claude for M365 add-in. Each needs a correction.

> "If the add-in rejects our collector address, traces fall back to Anthropic."

There is no fallback. After the add-in loads an OpenTelemetry collector address that it refuses, neither the collector nor Anthropic receives traces or logs. Metrics carry on as before.

> "A collector delivered by the Enterprise Admin Console always gets prompts."

A collector named in an administrator-managed settings document, such as the one that console delivers, is limited to the kinds of content the document selects. With nothing selected, no conversation or tool content arrives.

> "Every device reports its RAM when a conversation can't be copied into storage."

Only browsers built on Chromium do, including the WebView2 runtime in Office on Windows. Their usage event gives rounded RAM, such as 8 GB, and the script memory limit in 1 GB bands from under 1 GB to 4 GB or more. Other browsers, including the one in Office on Mac, yield unknown.

> "Metrics sent to Anthropic say nothing about the document."

They state whether the open file is read-only and whether it is the sample file opened at installation. Word metrics add the Track Changes setting and which list edit Claude attempted: new bulleted list, new numbered list, or added item.

> "Outlook metrics record each draft's exact size."

The HTML size is one of five ranges. It is reported when the user presses the button that opens or inserts a draft Claude wrote that is not yet saved in the mailbox. The metrics also say whether the draft has a table, whether it has a bulleted or numbered list, and whether its lines were rewritten to fit Outlook's size limit.